Whether an operation's toolpath was verified, and with what result, is visible to the estimator operation by operation. Only the CAM path, where Fusion generates toolpaths, produces such a result. For the feature path, which computes cut time from cutting data instead, the entry reads "not run — feature path". This is the Toolpath check column of the internal cost sheet that Claude for Manufacturing's quote-build skill produces.